**Q: Which RFP requirements are dealbreakers rather than nice-to-haves?**

Look at the verb. The go/no-go reference in the grant-rfp-writer skill of Anthropic's Small Business plugin treats anything written with "shall," "must," or "will be required to" as a disqualifier, not a preference. It calls these mandatory qualifications and names common ones that end bids:

- Past performance thresholds, such as "three contracts of similar scope within five years"
- Licensing
- Bonding: bid, performance and payment bonds
- Insurance
- Facility or personnel clearances, which have long lead times and are frequently fatal to a first-time bidder
- Named key personnel with stated credentials
- A DCAA-adequate accounting system, for some cost-reimbursement work
- Match or cost share